**Worked example: reviewing a repository with notebooks in Claude Code 2.1.348**

Suppose a Git repository holds notebooks that pass through `nbstripout`, one of the repository's own git filters. Here is what a developer sees while reviewing changes with Claude Code 2.1.348.

**In VS Code.** Claude edits some files with Bash commands while running in auto or bypass permissions mode. As of 2.1.348, those files appear in Review Session Changes. The addition works in Git repositories only, so this project qualifies.

**In a cloud session.** The developer opens a diff view and finds no content for the notebooks. That is the intended behavior: in sandboxed, cloud and Remote Control sessions, diff views show nothing for files that the repository's own git filters change.

**On a self-hosted runner without workspace trust.** A breaking change applies here. Git reads skip most of the clone's filters, with plain Git LFS as the exception, so a diff can fail or report false edits. A partial clone may need a full fetch. The reads fail on a symlinked `.git/index` or `.git/objects` entry, and they ask first for `git ls-remote`, after a prefix like `timeout`, and on Windows.

**During code review.** On Opus 5.5 or Fable below max effort, `/code-review` in the terminal or cloud hunts for missed bugs and hides minor findings. To see them, the developer adds `--include-nits` or `--include-pre-existing`:

```
/code-review --include-nits
```